# Conversation at the whiteboard: escalating a support chat from Claude Sonnet 5.6

*Two engineers are planning a Messages API support bot that changes models mid-chat.*

**Priya:** Chats start on Claude Haiku 5.5 and escalate to Claude Sonnet 5.6. Should I strip the thinking blocks, the ones holding the model's reasoning, before the handoff?

**Tomás:** No, send the whole history. Whenever a router, rollback or fallback moves a conversation, the API discards the blocks that the target can't read, and those aren't billed. Here the reasoning survives anyway. Claude Sonnet 5.6 takes reasoning from Haiku 5.5 or earlier, Sonnet 5.5 or earlier, and Opus 5.5 or earlier, and from no other model.

**Priya:** What about escalating again?

**Tomás:** Claude Opus 5.6 is the one other model that Sonnet 5.6's reasoning carries over to. Any other target gets the chat without those blocks. If the chat comes back later, Sonnet 5.6 reads its own blocks again.

**Priya:** Our evaluation job replays saved chats from a separate account.

**Tomás:** Then check whether it's linked. Sonnet 5.6 thinking blocks work only in the account that produced them or a linked one. The API drops them anywhere else, so replay each chat through the account that created it.

**Priya:** Last item. I wanted to stream thinking summaries so customers see activity after an escalation.

**Tomás:** On Sonnet 5.6 a summary shows up only once the reasoning is over, so it can't serve as live progress. Build another indicator, or swap the summaries for thinking titles, which are in beta. And since we call the API through LiteLLM, guard against timeouts while Claude thinks. The same goes for any client that waits for text.